**A colleague told me "Tunnel OAuth configuration" should always stay off when adding MCP tunnel connectors. Is that really a blanket rule?**

It isn't. In Claude Enterprise, the standard add-connector steps do leave **Tunnel OAuth configuration** off, which is probably what your colleague remembers. There is a case where you set it instead of following those standard steps.

That case has three conditions. The MCP server's OAuth authorization server is inside your network, or its source-IP allowlist blocks Anthropic. The authorization server has a route on the tunnel. And there is no split metadata for it. Change either of the last two and the answer changes: with no route you follow the separate OAuth sign-in setup, and with a route plus split metadata you check the route's hostname in `authorization_servers` before using the standard steps.